The first Argo CD sync went through, so a developer at a tutoring marketplace marks the Claude Enterprise MCP tunnel ticket as done. The team made its own certificate authority (CA) for the tunnel and gave it to the deployment.

With that option, named **Your own CA**, one step remains. After the first sync, the developer sets `setup.skip: true` in the values under `helm.valuesObject` and syncs a second time.

The reason is the setup component, the part of the stack that can create the proxy's server certificate. Unless the value is set, later setup runs on Argo CD can hand running pods a certificate that the tunnel doesn't trust.

The ticket can close once the second sync is done and the pods are Ready. The `tunnel-ca` Secret also stays out of the Application's manifests so that a prune can't remove it.